**I uploaded my PDF. What do I put in the message now?**

*First week with the Anthropic Python SDK. I can't see how a Files API upload connects to the chat call.*

The link is the `id` on the object that the upload returns. Open the PDF in `"rb"` mode, pass `client.files.upload` a tuple of file name, file object and `"application/pdf"`, then place that ID in a `document` block whose source type is `"file"`:

```python
import anthropic

client = anthropic.Anthropic()

with open("lease.pdf", "rb") as f:
    file_upload = client.files.upload(file=("lease.pdf", f, "application/pdf"))

message = client.messages.create(
    model="claude-opus-5-6",
    max_tokens=1024,
    messages=[{
        "role": "user",
        "content": [
            {"type": "document", "source": {"type": "file", "file_id": file_upload.id}},
            {"type": "text", "text": "When does this lease end?"},
        ],
    }],
)
print(message.content)
```

Amazon Bedrock and Google-managed Claude Models on Google Cloud take base64 sources only, and Microsoft Foundry requires a Hosted on Anthropic deployment for `file_id`.